# Decision guide: what to ask Claude Code when you don't know the code

Claude Code, Anthropic's coding agent, supports the Discover stage of development (exploring a codebase and its history, searching documentation, onboarding and learning) and the Design stage (planning projects, developing tech specs, defining architecture). When you are unfamiliar with a codebase, the right prompt depends on what you already have in hand.

| What you have | What to send | What comes back |
| --- | --- | --- |
| A module, function, or subsystem you must understand before changing it, such as inherited code | "walk me through how the payment retry logic works" | A plain-language account of control flow, with entry points, decision branches, edge cases, and links to the rest of the system |
| A behavior you know exists but cannot find by filename or simple text search | "where do we validate email addresses in this codebase?" | File paths and line numbers with surrounding context |
| A runtime error or stack trace | The pasted trace | An explanation drawn from the referenced files, such as what is undefined and why, and a proposed fix |
| An error with no clean trace | Any available log output | The failure reconstructed from context |

Two details refine the choice. A walkthrough can be extended with follow-up questions like "where does X get set." A location search that turns up several matches also tells you which one is the source of truth.

None of these requests needs configuration. Among the ten tasks developers most often bring to Claude Code, the one that does is issue-tracker integration, which takes a one-time setup of an MCP connector (MCP is the open standard through which the tracker is connected).